Refusal and shortening are the two treatments that self-hosted Claude Managed Agents applies to large output from Model Context Protocol (MCP) servers.

- **Refusal** applies to responses over 8 MiB. The model reads an error instead of the tool's result.
- **Shortening** applies to long results within that size. The server stores them, up to 8 MiB, but the model might read only part.

The amount stored can be reduced by lowering `mcp.max_result_bytes` in the MCP server settings.